**Email checks at Claude apps gateway sign-in**

A multi-tenant identity provider that is misconfigured is a risk the Claude apps gateway can add a second layer of defense against. It does so by looking at the email in the OpenID Connect id_token and refusing the token when the domain is not one you listed, ignoring letter case. The optional setting that holds the list is `oidc.allowed_email_domains` in `gateway.yaml`. One other email rule needs no configuration at all: when the token's `email_verified` claim is explicitly `false`, the gateway turns the token away.